Testing is the state in which every new Sign in with Claude OAuth app (beta) begins, and it turns away anyone missing from the **Test users** list. That person is shown a message saying that the app is in testing. Your app learns of the refusal if the person comes back to it, in which case it receives `access_denied`. Adding their Claude account email address to the list in the Claude Console lets them sign in.